**Memo to a new teammate: choosing a thinking mode for our Claude Opus 4.6 router**

You asked why the ticket router sends `thinking: {"type": "adaptive"}` when Claude Opus 4.6 (`claude-opus-4-6`) also supports the legacy manual mode, `thinking: {"type": "enabled", "budget_tokens": N}`. Thinking is off by default on this model, so we had to pick one.

We turned thinking on because the Claude API lets Claude reason through tool selection and through the results that tools return. That pairing comes with two limitations. One is bookkeeping: the `thinking` blocks of the last assistant message must be sent back during tool use. The other concerns `tool_choice`, the parameter that governs whether a tool call can be forced, and it differs by mode.

Under manual extended thinking, `tool_choice` may be `{"type": "auto"}` (the default) or `{"type": "none"}` and nothing else, which rules out forcing a call. Adaptive thinking, where Claude chooses when and how much to think, accepts forced tool use apart from certain models listed as exceptions. Look up any model on that list before you write a step that forces a tool.

Forcing has a cost to plan for. Where the API accepts a forced call under adaptive thinking, thinking is skipped for that response. The content starts with the tool call, and no `thinking` block appears. Any logger or parser that assumes the first block is thinking will break, so select blocks by `type`. If you want reasoning before a tool is chosen, don't force that step.

The deciding reason was interleaving. Our router makes several lookups per ticket and should reason about each result before the next call. On Claude Opus 4.6, only adaptive thinking interleaves, so a manual budget would not give us thinking between tool calls.